Half a file is what a sandboxed agent could read if a customer's refreshed OAuth access token were written straight into the existing credentials file. Linked billing (Claude Platform OAuth, in beta) avoids this with write-then-rename: fill a new `0600` file, then move it over the old one. This Python function, executed as the agent's user inside the sandbox, does so with `tempfile.mkstemp`, `os.fdopen` plus `json.dump`, and finally `os.replace`:

```python
import json
import os
import tempfile
from pathlib import Path


def write_credentials_file(
    config_dir: Path, profile: str, token: str, expires_at: int
) -> None:
    """Run this in the sandbox, as the agent's user."""
    credentials_dir = config_dir / "credentials"
    credentials_dir.mkdir(mode=0o700, parents=True, exist_ok=True)
    body = {"type": "oauth_token", "access_token": token, "expires_at": expires_at}
    handle, temporary_path = tempfile.mkstemp(dir=credentials_dir)  # mode 0600
    with os.fdopen(handle, "w") as temporary_file:
        json.dump(body, temporary_file)
    os.replace(temporary_path, credentials_dir / f"{profile}.json")
```